**I want Claude to click around in a real browser from my Python code. Does the Anthropic Python SDK have something for that, or do I write every action as my own tool?**

The Anthropic Python SDK includes a browser toolset for this job. You use it by subclassing `BetaAbstractBrowserToolset20260801`, or its async twin if your code is asynchronous, and your subclass drives the real browser.

Two behaviors differ from ordinary function tools. The tool runner (`client.beta.messages.tool_runner()`, which calls tools automatically in a loop) keeps the runnable toolsets it was created with, so `runner.add_tools()` and `runner.remove_tools()` can't add or drop a browser toolset mid-run. Also, when a browser toolset raises a `ToolError` to report a failure, the model receives only that error's text blocks.